**Worked example: following a failed run with Dagster+ MCP**

Suppose a data engineer has added the Dagster+ MCP plugin to Claude and learns that a run in the team's Dagster+ deployment has failed. This example follows one way the conversation could go and names the plugin's tools that relate to each stage.

The engineer begins by asking Claude what went wrong. Dagster+ MCP opens run logs and Insights to Claude, and these are what help a user trace a failure or notice a trend. The tools named for runs at this stage are `get_run`, `get_run_logs` and `get_run_alert_notifications`.

Next, the engineer asks about the asset involved. The plugin carries five tools in its asset group: `get_asset`, `get_assets`, `get_asset_location`, `get_assets_locations` and `list_asset_checks`.

Having read the findings, the engineer wants the problem recorded. Dagster+ MCP has exactly two tools that mention issues in their names, `create_issue` and `add_link_to_issue`.

Finally, the engineer decides to start work again. The two launch tools in the plugin are `launch_asset_run` and `launch_job_run`.

Laid out in the order that the example reached them, one possible selection of tools is:

```
get_run
get_run_logs
get_asset
list_asset_checks
create_issue
add_link_to_issue
launch_asset_run
```

This order belongs to the example, and a different question from the engineer would call on a different set of the plugin's tools.